A developer at a property management company runs a tenant help bot. Every question goes out with the same long set of building rules and instructions in front of it, and she notices she is waiting for, and paying for, that identical opening text thousands of times a day.

Prompt caching on the Claude API addresses this. It lets the API resume from a specific prefix, meaning the opening part of a prompt, instead of processing it afresh. For repetitive tasks or prompts with consistent elements, this significantly reduces both processing time and cost. In the Messages API she opts in with a `cache_control` field, for example `cache_control={"type": "ephemeral"}` at the top level of the request in the Python SDK. Later requests that share a recently cached prefix reuse it automatically.